**Planning an internal admin panel for Managed Agents (Claude PHP SDK)**

Our operations team wants a small PHP web panel for Claude Managed Agents. Each route maps to one call on `$client->beta`.

*Environment pages.* The index page shows the result of `environments->list()`, and the detail page loads one environment by its ID.

```php
$environments = $client->beta->environments->list();
$env = $client->beta->environments->retrieve($environmentId);
```

*Delete button.* It runs `$client->beta->environments->delete($environmentId)`. The platform permits this only if no sessions reference the environment, so the button's label states that condition.

*Detach button.* A resource is something attached to a session, such as a file. Removing one takes two identifiers, so the form posts both. The resource ID comes first, and the session ID travels in `sessionID:`.

```php
$client->beta->sessions->resources->delete($resourceId, sessionID: $sessionId);
```

*Save button.* Next to each session file, this action fetches the content by file ID and writes it to the server's disk.

```php
$content = $client->beta->files->download($fileId);
file_put_contents('output.txt', $content);
```

*Webhook route.* Incoming requests are not trusted until `unwrap` has compared their signature with `ANTHROPIC_WEBHOOK_SIGNING_KEY`. It needs the body from `php://input` and the request headers, and it either returns the typed event or throws.

```php
use Anthropic\Core\Exceptions\WebhookException;

try {
    $event = $client->beta->webhooks->unwrap(file_get_contents('php://input'), getallheaders());
} catch (WebhookException $e) {
    http_response_code(400);
    exit;
}
```

Answering with status 400 is our own choice. Only code placed after the `try` block sees a verified `$event`.